# Case study: why a developer's everyday browser profile is the wrong starting point

A developer prototypes an agent with the beta browser toolset in the Claude Python SDK. To skip login screens, she points the driver (her code that operates the browser) at the profile she uses every day. She then considers enabling `javascript_exec`, the toolset member that runs script in a page.

The profile is the first problem. `javascript_exec` acts with the page's own authority, which covers its cookies, its storage, and its signed-in sessions. The test for any signed-in account is whether she would hand its data and actions to Claude. If she wouldn't, the browser profile must not be signed in to it. A fresh profile is the recommended start.

The second problem is where the browser runs. Each session should get a dedicated, minimal-privilege container or VM. Inside it, the browser runs as a non-root user, and the root filesystem is read-only where the browser allows that. The environment holds no credentials. The only host mounts are the upload and download directories she configured, if there are any, and no filesystem is shared with other tools that Claude can call. Her script stays outside the container, because it holds the API key and the conversation.

Isolation doesn't make page content trustworthy. Everything a page returns is untrusted: its text, screenshots, console and network entries, tab titles, and download names. A tab title deserves the same suspicion as the body of the page.

The same guidance holds for the TypeScript SDK.